Three engineers at a coffee roastery's subscription business agree to reach Claude through AWS for their tasting-note generator. Each brings sample code to the review, and no two samples import the same class. The team suspects that two of them are wrong.

All three can be legitimate, because AWS customers have three separately documented routes to Claude, each with its own SDK client:

| Route | SDK client |
| --- | --- |
| Claude Platform on AWS | `AnthropicAWS` |
| Claude in Amazon Bedrock | `AnthropicBedrockMantle` |
| Amazon Bedrock through `bedrock-runtime` | `AnthropicBedrock` |

The team picks the route first and then keeps the sample whose client matches it. The two Bedrock names are easy to confuse: `AnthropicBedrockMantle` belongs to Claude in Amazon Bedrock, while `AnthropicBedrock` belongs to `bedrock-runtime`. Setup instructions should be taken from the chosen route's own page.